**"Settle events" in Claude Managed Agents: which ones count? Is `user.message` one?**

No, `user.message` is not on the list. Settle events in Claude Managed Agents are those that resolve work already in progress rather than starting new work, and there are four:

- `user.tool_confirmation`
- `user.tool_result`
- `user.custom_tool_result`
- `user.interrupt`

The category matters because these are the only events that a session accepts when it is waiting on your client (`stop_reason: requires_action`) or paused at its budget (`budget_reached`). If the agent is blocked on the output of your custom tool, for example, `user.custom_tool_result` settles it. There is one exception: with async tools, a session waiting on your client usually takes a `user.message` as well.